The Enterprise Admin Console is a way to manage a Claude Desktop deployment in which administrators save settings that Anthropic delivers to users' apps. It doesn't change where conversation content travels: prompts, responses, and files go to the organization's inference provider, the same as in a deployment configured with MDM or a bootstrap server. What Anthropic holds is the organization's user list and the saved settings. When the organization turns on usage analytics, Anthropic also holds token and session counts from users' apps.